**What to confirm before `docker compose up -d` on a tunnel host**

A current timestamp and a nonzero size in a file listing tell you that the connect token for a Claude Enterprise MCP tunnel was saved. With the token read into a shell variable, these commands, run from the Docker Compose deployment directory, write it and list it:

```bash
read -rs TOKEN
printf %s "$TOKEN" | sudo install -m 0400 -o 65532 -g 65532 /dev/stdin data/connect-token
sudo ls -l data/connect-token
```

The flags set mode `0400` and make `65532` the owner and the group. Start the stack with `docker compose up -d` only after that listing of `data/connect-token` looks right.